**So I wired up the pattern that greys out old MCP App widgets, and mostly it works, but one older cart stays clickable even after Claude renders a new one. What could cause that?**

Check whether that widget's `toolresult` event carried the election key, the `{createdAt, seq}` pair that your server returns in `structuredContent`. The basic listener only joins the election when `createdAt` is a finite number:

```ts
if (sc && Number.isFinite(sc.createdAt)) {
  orderKey = sc.createdAt;
  seq = Number.isFinite(sc.seq) ? sc.seq : undefined;
  keyFinalized = true;
  announce();
}
```

In this TypeScript, `sc` is the event's cast `structuredContent`, and `announce()` broadcasts the key on the shared `BroadcastChannel`. With no key in the event, `announce()` is never called, and the widget stays live when a newer copy appears in the Claude conversation.